Ingrid added two packages to her provisioning script for a research group's Linux workstations, and the next morning one analyst found that every shell command Claude tried in a Claude Desktop Code session failed.

The packages were `bubblewrap` and `socat`, which the Code session sandbox needs on Linux devices and SSH hosts. Once both are on a machine, every sandboxed shell command fails for any user for whom `bubblewrap` can't start. Installing them together skipped the chance to catch that.

The safe order has three parts. Install `bubblewrap` alone, check that it starts for the users who run sessions, and install `socat` only if every check passes. The interim state has a cost that Ingrid should know about: without `socat`, shell commands run unsandboxed unless a setting requires the sandbox. She splits her script so that `socat` arrives only on machines that passed.